**How a prompt to Claude becomes a sentence**

When a prompt such as "What do you think?" reaches Claude through the Claude API, the reply is assembled one token at a time, and the cycle runs again after each selection until full sentences form. First the input is split into smaller chunks, a step named tokenization. Next Claude works out how probable each possible next word is, which is called prediction. Finally it picks one token according to those probabilities, and that last step is known as sampling.